**Q: I heard Review Replies for Etsy can help rewrite product descriptions from what customers say in reviews. Is that true?**

It is. The Review Replies for Etsy plugin in the Claude marketplace includes a skill called `use-reviews-in-listing`, which takes what buyers say in Etsy reviews and uses it to improve a listing. The plugin's marketplace entry names three ways it does this: answering common questions, fixing unclear facts and using buyers' own words. A seller would turn to this skill when wanting to make better descriptions or FAQs out of reviews. It differs from the plugin's `reply-to-reviews` skill, which drafts public replies to reviews, because here the output goes toward the Etsy listing itself.